**`search-apify-docs`, `fetch-apify-docs` and `report-problem`**

`search-apify-docs` and `fetch-apify-docs` are the two documentation tools in the Apify plugin for Claude. The plugin also includes a tool named `report-problem`. All three appear in the tool list on Apify's page in the Claude marketplace, where Apify is described as a marketplace of tools for web scraping, crawling, data extraction and web automation.